During code review of a patent prior-art search agent, a comment in the configuration stands out: "total output for one search can never exceed `max_tokens`." The agent calls the Claude API with thinking on and loops over a search tool until Claude writes its report.

The comment is wrong, and trusting it is a pitfall. `max_tokens` holds for one request only. A search is one assistant turn spread over many requests, one more each time the code sends back tool results, so the limit applies afresh each time and never covers the sum. The feature that works at the level of the turn is the task budget. It reaches Claude as a target for the turn, so the corrected comment should call it a target. The reviewer also notes a related cost: thinking from the turn's earlier requests stays in the context and is billed as input.